**Channel member edits** is the Claude Tag setting that decides whether a Slack channel member can request a plugin, which is a packaged set of skills. Unless it is set to **Block**, a member can ask Claude to add a plugin available to the organization, either in the channel or from the channel's Configure page. Claude proposes the change, and it adds the plugin only after someone in that channel selects **Confirm**.